**Troubleshooting: every page that Claude generates looks like a template**

*Symptom.* An application asks Claude for web pages through the Claude API, and the results feel interchangeable. The layouts are predictable, the components follow familiar patterns, purple gradients sit on white, and nothing reflects the subject of the page.

*Diagnosis.* These traits match the generic AI-generated aesthetics listed in Anthropic's sample `<frontend_aesthetics>` system prompt, a snippet written to encourage better frontend design. Its list covers overused font families, clichéd color schemes, predictable layouts and component patterns, and cookie-cutter design lacking context-specific character. Check whether the system prompt says anything about design at all.

*Fix.* Add the snippet to the system prompt. For washed-out color and flat surfaces, these two items from it apply most directly:

```text
- Color & Theme: Commit to a cohesive aesthetic. Use CSS variables for consistency.
Dominant colors with sharp accents outperform timid, evenly-distributed palettes. Draw
from IDE themes and cultural aesthetics for inspiration.
```

```text
- Backgrounds: Create atmosphere and depth rather than defaulting to solid colors. Layer
CSS gradients, use geometric patterns, or add contextual effects that match the overall
aesthetic.
```

The first replaces an evenly spread palette with a few dominant colors and sharp accents, held consistent through variables. The second moves backgrounds away from a single solid fill.

*Further options.* A full frontend-design skill definition can be read on GitHub: open the `anthropics/claude-code` repository and go to `plugins/frontend-design/skills/frontend-design/SKILL.md`. If the design work need not go through the API, Claude Design offers a canvas with design tools on which Claude produces designs and revises them interactively.